With neither retrieved examples nor step-by-step reasoning, `claude-haiku-4-5` classified insurance tickets at roughly 70% accuracy whatever the temperature, a sign that it was working mainly from the category definitions. Supplying retrieved similar tickets (retrieval-augmented generation, RAG) lifted the range to about 89–94%, from 89.71% at temperature 0.8 to 94.12% at 0.0. Both sets of figures came from the Promptfoo evaluation run recorded for the Claude Cookbook's "Classification with Claude" guide on that older model; current Claude models no longer take a `temperature` setting.